A job that works in two workspaces through Workload Identity Federation on Claude Platform performs two exchanges, because each minted token is scoped to the workspace named when it was issued. The Anthropic SDK reads that name from `ANTHROPIC_WORKSPACE_ID`. Users of the `ant` CLI cannot rely on the variable alone, since `ant` leaves it out of the exchange when no profile is in use. Their route is a federation profile, a named configuration file that sets `workspace_id`, chosen by putting its name in `ANTHROPIC_PROFILE`.

```bash
export ANTHROPIC_PROFILE="staging-profile"
```